**Q: How does policy-monitor decide which mode to run?**

The input decides it. In the privacy-legal plugin from Anthropic's claude-for-legal repository, the skill runs in sweep mode when it gets no argument, when it gets `--sweep`, or when a schedule triggers it. Sweep mode scans the outputs folder and diffs everything since the last sweep against the current policy. Describing a proposed new practice starts direct query mode, which diffs that practice against the policy and suggests updates.

```
/privacy-legal:policy-monitor
/privacy-legal:policy-monitor "We want to start using behavioral data to personalize onboarding emails"
```

The first line runs a sweep and the second a direct query. Scheduled execution requires a scheduled-tasks integration, which is not bundled with the plugin.